Fatima's insurance-software team reaches Claude through its Amazon account. A colleague gave her a command for halting an agent job, but it expects an Anthropic API key, and she holds AWS credentials.

On Claude Platform on AWS, the beta Stop Work endpoint, which stops a unit of work in a self-hosted environment, lives at a regional AWS address and is signed with those credentials:

```bash
curl https://aws-external-anthropic.$AWS_REGION.api.aws/v1/environments/$ENVIRONMENT_ID/work/$WORK_ID/stop \
    -H 'Content-Type: application/json' \
    -H 'anthropic-version: 2026-10-21' \
    -H 'anthropic-beta: managed-agents-2026-04-01' \
    --aws-sigv4 "aws:amz:$AWS_REGION:aws-external-anthropic" \
    --user "$AWS_ACCESS_KEY_ID:$AWS_SECRET_ACCESS_KEY" \
    -H "x-amz-security-token: $AWS_SESSION_TOKEN" \
    -H "anthropic-workspace-id: $ANTHROPIC_AWS_WORKSPACE_ID" \
    -d '{}'
```

The `--aws-sigv4` and `--user` options sign the request. The session token goes in `x-amz-security-token`, and the workspace ID goes in `anthropic-workspace-id`. Fatima's empty body requests a graceful shutdown.